`user.tool_confirmation` carries an approval decision to a Claude Managed Agents (beta) session. For a custom tool call (`agent.custom_tool_use`) whose `evaluated_permission` is `ask`, send it before doing anything with the tool, with `result` set to `allow` or `deny`, and run the tool only on approval. A call marked `allow` runs directly, and any other value means the tool is not run. In this Python handler, `approved_by_user` and `call_tool` stand for your own functions.

```python
match event.evaluated_permission:
    case "allow":
        allowed = True
    case "ask":
        allowed = approved_by_user(event.name, event.input)
        client.beta.sessions.events.send(
            session_id,
            events=[
                {
                    "type": "user.tool_confirmation",
                    "tool_use_id": event.id,
                    "result": "allow" if allowed else "deny",
                },
            ],
        )
    case _:
        allowed = False
if allowed:
    result = call_tool(event.name, event.input)
```